A customer reports odd output from an AI feature, and the on-call engineer cannot tell whether the underlying model or her company's surrounding code is responsible. Emergent has a way to separate the two, described by Mukund of Emergent in "The Claude Code guide for startups" (August 20, 2026). The method depends on one condition: Emergent's app builder also uses Anthropic models behind the scenes. Because of that, when the team sees a behavior on its product, it can quickly debug locally via Claude Code to tell whether the cause is model behavior or a harness issue, meaning a problem in the software around the model. Mukund said of the practice: "This has tremendously helped improve our triage cycles."